`/var/log/claude-otlp` is the folder where the OpenTelemetry Collector's file exporter stores logs from Claude Desktop on third-party (3P). Create it before restarting the collector. The collector's account needs permission to write to it, and nobody except that account and the people who analyze the files should be able to open it. For a collector that runs in a container, place the folder on a volume that outlives the container.